At what point does a broken attachment become visible in Claude Managed Agents (beta)? It shows up before the run, on the request that creates the session. An invalid `file_id` and an unreachable GitHub repository are both reported there, not in the middle of the agent's work. The reason is timing: the platform resolves a session's resources, its attached files, repositories and memory stores, as part of the session create call.